**Why unknown ASM values produce warnings instead of errors**

If Allotrope adds new techniques, units or sample roles after December 2024, a validator built on that month's Allotrope Simple Model (ASM) specification would not recognize them. To stay forward compatible, one validator flags unknown values with a warning for manual verification and does not block them; `--strict` mode turns those warnings into errors. This soft validation approach belongs to Anthropic's `instrument-data-to-allotrope` skill, whose rules draw on https://gitlab.com/allotrope-public/asm and carry a last-updated date of 2026-01-07.